**Q: I understood that `test-hook.sh` from plugin-dev lets me try a hook on sample input before I ship it. Have I got that right?**

A: Yes. `scripts/test-hook.sh` is a utility in the hook-development skill of Anthropic's plugin-dev toolkit, found in the claude-plugins-official repository. Its purpose is to test Claude Code hooks with sample input before deployment. A hook here means an automation script that executes when a Claude Code event occurs, such as PreToolUse before a tool runs. In the skill's implementation workflow, this test comes after you validate `hooks/hooks.json` with `scripts/validate-hook-schema.sh` and before you test the hooks inside Claude Code itself with `claude --debug`.